**How does the pitch-deck skill work out which of my numbers go on which slide?**

That work happens in Phase 2, content mapping, of the pitch-deck skill in Anthropic's anthropics/financial-services repository. Claude is told to open the template and review it visually first, so that its structure, style and existing content are understood before anything is modified. It then identifies all placeholder areas and content boxes and maps the source data to the matching template sections, with the skill's `slide-templates.md` reference file as guidance. Claude also picks out the placeholder guidance boxes, which are colored instruction boxes left by whoever created the task, and notes any data gaps or mismatches.